**Organization default environment and channel pinning for Claude Tag**

The organization's default environment, set at claude.ai/admin-settings/claude-code, is one of two ways to determine which cloud environment a Claude Tag channel uses. Either a shared environment or a self-hosted environment can serve as that default, and Owners are the ones who choose it. The second way is pinning, which attaches an environment to a particular channel from the Claude Tag admin settings.